**Q: Dusting off an old script for Opus 4.8. It has `top_k` and a thinking budget. Which line is causing the 400?**

Either would. Two features are removed on Claude Opus 5.6, Claude Sonnet 5.6, Claude Opus 5.5, Claude Opus 5, Fable 5/5.1/5.2, Opus 4.8 and Opus 4.7, and the Claude API returns a 400 for each.

The first is sampling control: delete `temperature`, `top_p` and `top_k`. The one allowance is that Claude Sonnet 5.6 can accept a default value before API version `2026-10-21`.

The second is the fixed budget, `thinking: {type: "enabled", budget_tokens: N}`. Replace it with adaptive thinking:

```json
{"thinking": {"type": "adaptive"}}
```